After halting a group of agent sessions, a systems administrator lists the sandboxes and finds that most are stopped but one is gone altogether. She suspects a bug. It is deliberate behaviour in the openshell-policy reference from `anthropics/claude-quickstarts`, which runs Claude Managed Agents tools in NVIDIA OpenShell sandboxes.

Its kill switch, `agentpolicy stop`, normally replaces a running sandbox's network rules with none and then stops the sandbox. It treats one case differently: a sandbox whose agent has killed its main process is deleted instead. The reason is a behaviour of OpenShell 0.1.2, which reports stopping such a sandbox as a success and leaves it running. A stop there would look finished while the sandbox carried on, so `agentpolicy stop` deletes it. A missing sandbox after a stop fits this case.